Getting the text of users' prompts into Cowork's OpenTelemetry events (Team and Enterprise plans) takes the **User prompts** checkbox under **Content capture** in **Organization settings > Data and privacy**; its counterpart in the device key `otlpContentCapture` is `userPrompts`. Expect a side effect, because ticking this box ticks **Claude's responses** as well. The link runs one way only: once the choice is saved, unticking the prompts box doesn't untick **Claude's responses**.